**Q: How do I keep Claude from finishing while tests are red? Using hooks in Claude Code.**

Have a `Stop` hook, which runs when the main agent finishes responding, return JSON with `decision` set to `"block"` and a `reason` that tells Claude why it should continue:

```json
{
  "decision": "block",
  "reason": "The tests still fail. Fix them before you stop."
}
```

To let Claude stop, leave `decision` out. `SubagentStop` hooks accept the same fields. Blocking has limits: after eight stop-hook continuations in a row Claude Code overrides the next block (a tool call resets the count), and a turn in which Claude returns structured output matching your JSON schema can end despite a block.